Two days after mailing a breach notice to a subcontractor, counsel for a construction company spots a date that needs correcting. His instinct is to open the file, fix the line and save over it.

The `/demand-draft` skill in the litigation-legal plugin of Anthropic's claude-for-legal repository rules that out. Its versioning instruction to Claude is direct: "Never overwrite a draft that has been sent." A revision made after sending is saved as a new numbered file, such as `draft-v2.docx`, following the skill's naming pattern:

```
~/.claude/plugins/config/claude-for-legal/litigation-legal/demand-letters/[slug]/draft-v[N].docx
```

Here `[slug]` identifies the demand and `[N]` is the version number. The skill's reason is that the history of sent versions is itself the record of what the counterparty received. With the earlier file left intact, counsel can still show exactly what the subcontractor read the first time.